**Q: My Wi-Fi dropped, and when my SSH session in Claude Desktop came back it said "Some output produced while you were disconnected may be missing here." Did Claude crash?**

That message doesn't report a crash. While Claude Desktop is disconnected from an SSH remote session, the remote server on the host keeps the most recent output of each running Claude Code engine in a 16 MiB buffer. On a Linux or macOS host, if Claude Desktop stayed open, it rejoins the running engine when it reconnects.

The session shows the message you saw when Claude Desktop can't load the whole conversation, so part of what Claude produced during the gap may not appear.